**Q: Which 400 errors should my client handle for the Claude API IP allowlist?**

The Claude API's beta IP Allowlist reference defines six errors with HTTP status 400:

- `ip_allowlist_cannot_remove_last_range`: an enforced list cannot be empty.
- `ip_allowlist_duplicate_range`: two elements of `ip_ranges` are the same network.
- `ip_allowlist_range_too_broad`: an added range is broader than the API accepts.
- `ip_allowlist_too_many_changes`: the request adds and removes more ranges than one request can.
- `ip_allowlist_too_many_ranges`: the list would grow past its maximum size.
- `ip_allowlist_would_lock_out`: the list is enforced, and the new list omits the requesting address.

Each error has an `error_code` and a `details` object that repeats the same `error_code`.